**Q: The Poptin popup plugin has a "Verified" label in the Claude marketplace. That means Anthropic built it, right?**

No, Anthropic did not build it. Pop Ups & Forms - Poptin is made by Poptin. "Verified" is the plugin's developer tier in the Claude marketplace, and it describes who the plugin comes from: Verified plugins come from developers whose identity Anthropic has verified. In this case the developer is Poptin, and Anthropic's part, as far as that label goes, is the identity check. If you are looking for the plugin by category, the marketplace files Pop Ups & Forms - Poptin under two of them, Marketing and Websites.